**Q: I went through the MCP Transports charter expecting a list of what they're building right now and found none. Isn't that where current projects are listed?**

The charter does not enumerate them. For the active work items of the Model Context Protocol (MCP) Transports Working Group, it sends readers to two places in the `modelcontextprotocol/transports-wg` GitHub repository. One is the set of open pull requests, at https://github.com/modelcontextprotocol/transports-wg/pulls. The other is the `roadmaps/` directory, at https://github.com/modelcontextprotocol/transports-wg/tree/main/roadmaps. Check both to see what is in progress. The same repository maintains the group's current technical focus and proposal strategy, within the boundaries that the charter sets.